# Evidence and its limits after a storage change

Changes to customer-owned storage in Enterprise Frontier Safeguards (EFS, a beta feature) don't take effect right away. An administrator who wants a workspace's Sealed Safety Data in the organization's own bucket therefore has to know what each observation proves.

The weakest observation is status. A bucket can be listed as **Active** in the Claude Console's **Storage destinations** before the change applies, with nothing new under `slab/` or `safeguards-data/slab/`. This state is normal after a correct setup. During it, the workspace's Sealed Safety Data might go to Anthropic-managed storage. One case differs, on Claude Platform only: when an existing workspace on Legacy Zero Data Retention (ZDR) gets its first bucket, Anthropic retains no more of its data than Legacy ZDR did until the change applies.

New objects under either prefix are stronger evidence, but the first one doesn't end the wait. Anthropic's servers adopt the change at different moments. Send test requests with no sensitive data until objects arrive, and continue with only test requests for 10 minutes more.

Even new objects prove nothing about a workspace whose bucket already receives data from a different workspace. In that arrangement, ask the Anthropic account team before sending real traffic.

Observations in an old bucket need care as well. Moves to a different bucket, or off EFS, are also delayed. After a workspace moves between two Amazon S3 buckets in a single save or request, new Sealed Safety Data can keep landing in the old bucket for a while. Such a move doesn't by itself route new data to Anthropic-managed storage. Keep the old bucket and leave Anthropic's access to it in place.